Trusting only a subfolder of a repository has a consequence from Claude Code 2.1.349: outside auto mode, Claude's `git status`, `diff` and `log` need approval first. The fix is to trust the top folder of the repository, and where that is the home folder the flag is:

```
--add-dir ~
```

Windows users face a separate git rule. With a `git` supplied by Cygwin or MSYS2, auto mode presumes uncommitted work exists, and it can check only once Git for Windows comes first on `PATH`.